**From a terse developer:** `ant profile set`, writable keys, complete list?

**Reply:** There are six. In `ant`, the Claude Platform CLI, a profile is the named record under which a sign-in is stored, and `ant profile set` can write these keys on it:

- `organization_id`
- `workspace_id`
- `scope`
- `client_id`
- `base_url`
- `console_url`

Give the key, the value and the profile name:

```bash
ant profile set workspace_id wrkspc_01... --profile other-ws
```

Watch out for `workspace_id`. Writing it stores the target workspace in the profile config, but credentials that were already issued are not rebound. Sign in again with `ant auth login` under that profile to get a token for the new workspace.